# Support reply: four problems with one rollout

Thanks for the details on your Claude Managed Agents (beta) rollout of the `multiagent_20261001` type. That type is not offered on Amazon Bedrock, so everything below concerns the other platforms. Your four reports have separate causes.

**The 400 on your agent update.** Your agent has a custom tool called `ant__lookup`, and the `ant__` prefix is reserved. Updates will keep failing until you send `tools` without that name. Rename or remove the tool in the same update that turns dynamic workflows on. Check the agents in both `predefined_agents` lists too, because a new session is refused with a 400 error if its own agent or any listed agent has such a tool.

**Listing your other lead agent.** That agent has `multiagent` set, which bars it from another agent's `subagents.predefined_agents` and `workflows.predefined_agents`. An agent is allowed to list itself in either place with `{"type": "self"}`. Expect that entry to read back as the agent's own `id` and `version`.

**The rollback that switched workflows on.** You sent `"workflows": null`. A `null` restores the default for the setting and all it contains, and the default is enabled. Turning the feature off looks like this:

```json
{ "multiagent": { "type": "multiagent_20261001", "workflows": { "type": "disabled" } } }
```

It then remains off until a later update enables it. Because `subagents` is left out of that body, its stored value is untouched; the same `null` and `disabled` rules hold for it.

**Monday's session ignoring Tuesday's edit.** Each session copies the setting at creation, so agent changes never reach sessions that already exist. Create a new session to pick up the edit.